`app.asana.com` is the host that comes preset when an admin connects Asana to Claude Tag; it appears in the field called "Allowed websites". The value the admin has to bring is the personal access token generated in Asana, and it goes into the field called "Claude's personal access token". Those two fields make up the connect form of the Claude Tag Asana connector, which is saved with **Connect**.